On his first on-call shift, Dele gets a notification that Claude Code cloud sessions on the company's hosts are slow to start, and he doesn't know which graph to open.

The company runs a Claude Code self-hosted environment, a public beta for Team and Enterprise plans, with on-demand runners. Runners execute sessions, and the orchestrator starts runners as sessions queue. Each of the two waiting alerts has its own order of checks.

For `ClaudeOrchestratorSessionsWaiting`, Dele looks at `claude_code_self_hosted_orchestrator_spawn_hooks_total` broken down by result, and then at runner workloads that don't start.

For `ClaudeOrchestratorQueueWaitHigh`, he first checks whether `ClaudeOrchestratorDisconnected` is firing, which signals that an orchestrator cannot reach the Anthropic control plane. After that he reads `claude_code_self_hosted_orchestrator_spawn_hooks_total` by result and `claude_code_self_hosted_orchestrator_spawn_hook_duration_seconds`.